**Our registry cleanup removes old images right after a deploy. Is that a problem when updating the Claude Code self-hosted Agent Proxy?**

It can be. When you update the proxy in Kubernetes, keep the previous image digest, and the image itself, until a session works through the new pod. They are what you need in order to roll back. The example Deployment pins its image by digest:

```yaml
image: <your-registry>/agent-proxy@sha256:<digest>
```

Note the old digest before you replace it, and hold off on deleting that image. Wait for the rollout to finish before you test a session, because until then old pods can serve requests and a check can pass on one of them:

```bash
kubectl --context '<context>' -n agent-proxy rollout status deployment/agent-proxy
```